One to two sentences is the length set for the key recommendation that opens a strategic brief from the chief of staff agent in Anthropic's claude-cookbooks repository. The prompt words it as "Key recommendation (1-2 sentences)" and pairs it with a second item, "Critical metrics impact". Those two items are the whole content requested for the Executive Summary section by the `strategic-brief` slash command in that Claude Agent SDK example.